**How Tabnine Came to Claude: A Sequence of Stages**

Anthropic's case study on Tabnine, an AI coding assistant, describes the company's adoption of Claude in an order that runs from an in-house model to a forecast.

**Stage 1: The stopgap.** Tabnine initially ran on a proprietary in-house large language model (LLM). That arrangement was a temporary measure.

**Stage 2: The search.** Wanting a better developer experience, the company, whose priorities are privacy, security and personalization, looked for a more sophisticated LLM. The search led to Claude.

**Stage 3: The evaluation.** Brandon Jung, Tabnine's VP of Ecosystem, said the team was impressed by two qualities of Claude 3.5 Sonnet: how well it explained code and how accurately it completed code. In the same evaluation Claude excelled at generating tests, covering tricky edge cases buried deep in the code. Tabnine evaluated competitors too, and found that Claude performed better in real-world developer scenarios.

**Stage 4: The decision.** Claude's security posture sealed the deal. When Tabnine evaluates LLMs it applies strict criteria for safeguarding customer data, a must for its users in regulated industries and the EU.

**Stage 5: The results.** After the integration, free-to-paid user conversions rose 20%, and monthly customer churn, the rate at which customers leave, fell by 20-30%.

**Stage 6: The forecast.** Looking ahead from the time of the case study, Jung predicted: "In a year, big banks and large companies will have 10+ different specialized Claude models."